Three related reports were enough to make an escalation a P1 in Claude Academy's escalation-triage example, and the P1 rating is why the team's P1 contact, Zoe, got mentioned. A probable duplicate ticket in that example was handled more cautiously: it was flagged, and the merge stayed with a support agent. Both calls were made by Claude Tag, working in a support team's escalations channel under an instruction to mention a person only for a P1.